A graduate student writing his first agent script wants to change one thing, the folder the agent works in. He worries that he must first fill in a long configuration with every possible value.

He doesn't have to. In the Claude Agent SDK, a session is configured by giving `query()` an options object, and no field on that object is required. The type is called `ClaudeAgentOptions` in Python and `Options` in TypeScript. He can set only `cwd`, the working directory, and omit the rest:

```python
from claude_agent_sdk import ClaudeAgentOptions, query

async def main():
    options = ClaudeAgentOptions(cwd="/path/to/repo")
    async for message in query(
        prompt="Summarize the open TODOs in this repo",
        options=options,
    ):
        ...
```

In TypeScript, the same setting goes under the `options` key next to `prompt` in the argument to `query()`.